# Questions and answers: approvals, network access, and background work in Claude Code's Bash sandbox

Bash sandboxing runs the shell commands that Claude issues in Claude Code within limits imposed by the operating system.

**Can I see fewer prompts once the sandbox is on?**
Yes. Auto-allow is a sandbox mode that approves most sandboxed Bash commands on your behalf, which cuts the number of permission prompts. It approves most of them, not all.

**If auto mode approves commands for me, do the limits go away?**
No. Auto mode is a permission mode in which Claude Code can approve commands without asking, and sandboxed commands stay limited whether you or auto mode approved them. A command that accidentally deletes files in the wrong folder or downloads a script from an unfamiliar website can fail instead of changing files outside your starting folder or connecting to a site you haven't allowed. Auto mode can, however, approve a request from Claude to run a command outside the sandbox with no prompt.

**What happens when a command contacts a server I haven't allowed?**
The permission mode decides. For a destination such as a package registry, the Manual permission mode has Claude Code ask you by default. Under `bypassPermissions` mode, the connection can go ahead without a prompt.

**Is background work sandboxed?**
Yes. The Monitor tool, which runs a command in the background and streams its output to Claude, is one of three covered tools. The others are Bash, used for commands such as builds and tests, and PowerShell, if you turn that tool on.

**What about programs that a command launches, and subagents?**
Programs started by Bash, PowerShell, or Monitor commands run in the sandbox, and subagents use the same sandbox.